**Why a repository can't turn on auto mode**

Committing a settings file doesn't let a repository switch its Claude Code self-hosted session into auto mode, where a classifier model screens actions before execution. In self-hosted environments (public beta, Team and Enterprise plans), that default counts only when it is read from the user-level settings file or the image-wide one, and a value in the checkout is not honored. The setting subject to this restriction is a `defaultMode` of `auto`.